**Q: Which Apple Health data can Claude on iOS see? Only steps?**

Much more than steps. With your permission, Claude reads six categories:

- **Activity:** steps, distance, flights climbed, active calories, exercise minutes, move and stand hours
- **Workouts:** type, duration, distance, heart rate data, calories burned
- **Vitals:** heart rate, resting heart rate, heart rate variability (HRV), blood pressure, respiratory rate, blood oxygen
- **Body measurements:** weight, height, body mass index, body fat percentage
- **Sleep:** total sleep time, sleep stages, time in bed, sleep efficiency
- **Nutrition:** calories consumed, macronutrients, water intake, and micronutrients if tracked

Access is read-only. Health features in the Claude iOS app are in beta, on Pro, Max and Ultra plans, for US users only. Claude is not a medical device and cannot provide medical guidance, so always consult a licensed professional.